Anthropic's guide "Building Effective AI Agents" offers starting advice to teams considering a multi-agent implementation, meaning a system of several coordinated, specialized agents. They should begin by clearly defining what they are trying to accomplish and build the simplest solution that meets their requirements. The guide also recommends designing for modularity and scalability from the beginning, a foundation that helps when capabilities later need to be added or scaled.